Hallucination reduction techniques for Claude, such as allowing "I don't know," grounding answers in direct quotes and verifying with citations, significantly lower the rate of factually incorrect or context-inconsistent output. They do not eliminate it entirely. Critical information in Claude's responses should therefore always be validated, and this matters most when the information feeds a high-stakes decision.